**Our researchers work in the Claude Science desktop app. I was under the impression that the Compliance API only covers Cowork and Claude Code transcripts. True?**

Coverage is wider than that. The Claude Science desktop app, running on the user's machine, is covered by the local session endpoints:

```
/v1/compliance/apps/sessions/local
```

Its sessions are identified by the `product_surface` value `claude_science`. Unlike Cowork and Claude Code, whose coverage is stable, Claude Science coverage is in beta. Your impression does hold in one case: in organizations with HIPAA readiness enabled, the local endpoints return Cowork and Claude Code sessions only, so Claude Science sessions are omitted there. The session endpoints are available only to Claude Enterprise organizations and require a Compliance Access Key with `read:compliance_user_data`.